**Our team uses Claude on Google Cloud, the Anthropic managed option. How do I fire a deployment from the command line there?**

Call the beta Run Deployment Now endpoint through `claude.googleapis.com`. The URL names your project, the `global` location and your workspace, then `invoke`, then the usual deployment path:

```bash
curl https://claude.googleapis.com/v1/projects/$ANTHROPIC_GOOGLE_CLOUD_PROJECT/locations/global/workspaces/$ANTHROPIC_GOOGLE_CLOUD_WORKSPACE_ID/invoke/v1/deployments/$DEPLOYMENT_ID/run \
    -X POST \
    -H 'Content-Length: 0' \
    -H 'anthropic-version: 2026-10-21' \
    -H 'anthropic-beta: managed-agents-2026-04-01' \
    -H "Authorization: Bearer $(gcloud auth application-default print-access-token)"
```

The bearer token comes from `gcloud auth application-default print-access-token`, not from an Anthropic API key variable. The request has no body, hence `Content-Length: 0`, and `$DEPLOYMENT_ID` holds the unique identifier of the deployment to run.